Captured Claude API traffic often mixes thinking settings: some requests say `enabled`, some `between_tools` or `disabled`, and some have no `thinking` key. A replay that measures how many `thinking` blocks the preserved-thinking check drops normalizes them all, and doing so does not change the verdict. Nothing shifts for keyless requests to Claude Fable 5.2, which already run this way. The three named types are rewritten, and the missing configuration is filled in, with the same target:

```json
{"thinking": {"type": "adaptive"}}
```